**I'm adding our very first repo on the Claude Ship page and a dialog popped up asking what Claude should do. I want PR Steward, so I just pick Steward?**

Hold off and click **Not now**. That dialog appears because nothing is listed under **Repositories** yet. It preselects **Code review**, which is billed. If you choose **Steward** instead, PR Steward (which pushes commits to pull requests) is switched on for your whole Claude organization and for the repositories you're adding, at a point when no spend limit has been set.

**Not now** leaves the repository in the list, so you can carry on with the remaining setup steps and turn PR Steward on from the page afterwards.